**We use Claude through Google Cloud for one product and AWS for another. What access do I need on each to manage OpenTelemetry destinations?**

A destination is the setting that points Claude's OpenTelemetry spans at your observability platform's OTLP endpoint, and the route to it differs by platform.

On Claude Models on Google Cloud (Anthropic managed), your IAM role decides what you can do. With `roles/claude.admin` you can open the Claude Console and add and change destinations. With `roles/claude.user` you can view destinations with the API.

On Claude Platform on AWS, you reach the Claude Console by signing in through the AWS Console.